# Writing the system prompt for a Managed Agents coordinator

Two gaps in a coordinator's `system` prompt are worth closing in a Claude Managed Agents multiagent session (beta, `managed-agents-2026-04-01`). The example is a coordinator that surveys customer interview transcripts and delegates pieces to subagents, each running in its own thread.

## Gap one: handing over context

A subagent's thread has a conversation history of its own and the tools from its own configuration. The coordinator's history and tools do not carry over; what the threads have in common is the container and its filesystem. That leaves two channels for anything a subagent must act on: the text of the delegated message, or a file written to disk.

```text
Subagents cannot see this conversation. Put the user's question and the
required output format in every delegated message. For long instructions,
write them to a file and give the subagent the path.
```

## Gap two: saying when to start a workflow run

Dynamic workflows let the agent start a run for work with many pieces, such as hundreds of documents. The `workflows` setting supplies only the ability, so it needs a companion line in the prompt that says when a run is called for.

An unconditional version is a mistake:

```text
Start a workflow run for every request.
```

Tie the line to a condition instead:

```text
Start a workflow run only when a request covers hundreds of transcripts.
Handle smaller requests without a run.
```

The reason is cost: each agent that takes part in a run uses tokens, so runs are reserved for tasks that need them. For a simple agent, such as one that summarizes a single transcript on request, leave dynamic workflows off altogether.